**Front-end code refused even though the credential is fine**

When an organization or workspace setting forbids direct browser access to the Claude API, front-end code calling the API gets rejected. Browsers attach an `Origin` header, and that header plus the setting triggers the refusal. Rotating the key is beside the point, and no tweak on the browser side helps; the remedy is to send the request from your own server. You can recognize the case by a 401 status and a message starting with `CORS requests are not allowed for this Organization`.